**Is it safe to retry adding a code to a tag key's list?**

Retrying is safe: if a code such as `CC-4410` already sits on a Claude Enterprise project tag key's list, adding it again hands back the existing entry with no change. The response also shows whether that entry is archived, which is the case when its `archived_at` field holds a timestamp. Alongside that field come `value`, `created_at` and `project_tag_key_id`. In the Admin API for project tags (beta), this response has the type `project_tag_value`.